`ANTHROPIC_PROFILE` selects a saved Claude API login by name, and a name with no matching profile is treated as an error by current Anthropic SDKs, which do not fall through to another credential. TypeScript before 1.0 and PHP before 1.0 skip the missing profile instead. The Anthropic CLI, `ant`, raises an error too from version 2.17.0, except when `ANTHROPIC_API_KEY` or `ANTHROPIC_AUTH_TOKEN` is set.